Open servers and authenticated servers differ by a single line in a Messages API request that uses Claude's MCP connector (beta). A Model Context Protocol (MCP) server that asks for no token is fully defined by `type`, `url` and `name`. One that does require authentication also gets an OAuth Bearer token in its `mcp_servers` entry, and the optional field that carries it is `authorization_token`:

```json
{
  "type": "url",
  "url": "https://example-server.modelcontextprotocol.io/sse",
  "name": "example-mcp",
  "authorization_token": "YOUR_TOKEN"
}
```